# How to download the results of a Message Batch from the Claude API

A Message Batch groups many requests together, and the Claude API returns their outcomes through a single endpoint:

`GET /v1/messages/batches/{message_batch_id}/results`

**1. Put the batch ID in the path.** The only path parameter is `message_batch_id`, a string that holds the ID of the Message Batch whose results you want.

**2. Add headers as needed.** Two string headers are defined for this endpoint, and both are optional: `anthropic-version` and `anthropic-workspace-id`. The call below sends the first one along with the API key.

```bash
curl https://api.anthropic.com/v1/messages/batches/$MESSAGE_BATCH_ID/results \
    -H 'anthropic-version: 2026-10-21' \
    -H "Authorization: Bearer $ANTHROPIC_API_KEY" \
    -o results.jsonl
```

**3. Read the response line by line.** The endpoint streams a `.jsonl` file, not one JSON document. Every line is its own JSON object and describes the result of one request in the batch, so the file has to be parsed a line at a time.

**4. Match on `custom_id`.** The API makes no promise that results arrive in the order in which the requests were submitted. The first line of the file may belong to any request. Each line includes a `custom_id` field, and that value is what ties a result to the request that produced it. This Python snippet, which uses only the standard library, builds a lookup table:

```python
import json

results = {}
with open("results.jsonl") as f:
    for line in f:
        item = json.loads(line)
        results[item["custom_id"]] = item["result"]
```

After the loop, `results` can be queried by ID regardless of where each line appeared in the stream.